A dermatology fellow, Amara, faces a blank page where her protocol must say why a doctor could take someone out of the trial. The NIH/FDA clinical trial protocol template in Anthropic's anthropics/healthcare repository gives example text in Section 7.2, to customize as needed. It lists reasons an investigator may discontinue or withdraw a participant:

- Pregnancy
- Significant non-compliance with the study intervention (the drug, biologic or device under test)
- A clinical adverse event (AE), laboratory abnormality, or other medical condition or situation making continued participation not in the participant's best interest
- Disease progression that requires discontinuing the intervention
- Meeting an exclusion criterion, newly developed or not previously recognized, that precludes further participation
- Being unable to receive the intervention for [x] days/weeks

Amara fills in the number and edits the list to fit her trial.